Halving the number of sessions abandoned with continuable work cost roughly 30 percent extra output tokens when Anthropic replayed recorded agentic coding product sessions on Claude Fable 5.2 at `medium` effort. The improvement was partial: most permission requests and offers to continue went away, while turns that itemize leftover work and stop persisted. Since fewer questions reach the user, anything risky or irreversible should pass through a confirmation step the developer controls. The change under test was a version of the "Finishing work" system prompt text.